`metadata.profiles` must include `host` when you map the `actor` object of an Anthropic Compliance API Security posture activity to the Open Cybersecurity Schema Framework (OCSF) 1.6.0. In OCSF, a profile is an optional attribute set, and `host` is the one that carries `actor`. The activity's `actor.type` is copied unchanged to `unmapped.actor.type`, as this excerpt with a sample value shows:

```json
{
  "metadata": { "profiles": ["host"] },
  "unmapped": { "actor": { "type": "user_actor" } }
}
```